A more temporary Claude session is what Niklas Gustavsson opens for a brief visit to one of his company's small repositories, or polyrepos, of which thousands still existed when he spoke on Office Hours. The bulk of his work takes place in a handful of very large shared repositories, or monorepos. That split reflects the setup at Spotify, which he said is moving gradually towards the monorepos.